A paint manufacturer runs its color-formula assistant in several workspaces. The engineer is about to bring the company's own encryption key to one of them and enable Anthropic's added safeguards on another, and wants to know about lasting side effects.

Either action turns on Access Transparency, which records Anthropic personnel access to the data it covers. Turning on Enterprise Frontier Safeguards (EFS, in beta) for a workspace triggers it, and so does attaching a customer-managed key. This holds on Claude Platform, on Claude Models on Google Cloud (Anthropic managed), and on Claude Platform on AWS.

It switches on one workspace at a time, so these actions affect the two workspaces the engineer changes. It can't be turned off once it's on, and attaching the key is itself permanent. For a company that offers EFS to its customers, different rules apply in the organization carrying customer traffic.